**If I deploy a Claude Code setting through Intune or Group Policy, developers can't just change it back in their own settings, can they?**

That's correct, they can't. According to the README for `examples/mdm` in the anthropics/claude-code repository, managed settings deployed this way sit at the top of Claude Code's precedence order, the ranking that decides which source wins when several define the same setting, and users cannot override them. This holds for the mobile device management (MDM) and policy routes that the examples cover: Jamf, Iru (Kandji), Intune and Group Policy. Complete documentation on managed settings and settings precedence is at https://code.claude.com/docs/en/settings#settings-files.